**Q: We need month-end balances from TRES Finance, but no commit ran on that date. What are our options?**

Use the Historical Balance Format report (`HISTORICAL_BALANCE`), which is generated by exporting Asset Balances with Time Capsule enabled. It reconstructs balances at any past date and does not depend on a commit existing at that date. The Archives report differs: it uses actual commit snapshots of collected data and requires a commit completed at or near the target date. The report catalog of the `tres-report-advisor` skill makes Historical Balance Format the default recommendation for most "historical balance" questions. Its listed uses are month-end close without a prior commit, auditor balance confirmation and ad-hoc historical lookups.